**Q: Quickest way to get from a Code session in Claude Desktop to the same folder in my own editor?**

Use **Open in**. Open the session's **⋯** menu, which you'll find after the session title or on the session's row in the sidebar. Select **Open in**, then pick an editor installed on your computer. The session's folder opens in that app. The same list offers your file manager, which is handy when you want to browse the folder's files without launching an editor.